**New to this: what is Claude Managed Agents asking of me when a session reports `requires_action`, and what am I allowed to send back?**

`stop_reason: requires_action` means that the session is waiting on your client. In that state a Claude Managed Agents session accepts only settle events, the name for events that resolve work already in progress: `user.tool_confirmation`, `user.tool_result`, `user.custom_tool_result` and `user.interrupt`. For example, an agent that is blocked on the output of a custom tool needs a `user.custom_tool_result` from you, and one blocked on a confirmation needs a `user.tool_confirmation`.

There is one exception to the settle-only rule. With async tools, a session waiting on you usually accepts a `user.message` as well. The word "usually" matters, so don't write code that depends on the message always being accepted.